**Our Postgres doesn't store passwords as SCRAM. Does that change how I point the self-hosted Claude Managed Agents server chart at it?**

Only slightly: drop `require_auth` from the connection string in `database.url`. For a database that does use SCRAM, `cma-server-values.yaml` for a new Kubernetes install looks like this, with your own registry and database address:

```yaml
earlierNames: false
image:
  registry: us-docker.pkg.dev/my-project/cma
database:
  url: host=10.20.0.5 port=5432 user=cma_server dbname=cma_server sslmode=require require_auth=scram-sha-256
environments:
  - name: default
    namespace: cma
```

In your case the URL ends at `sslmode=require`. `earlierNames: false` is the setting for a new install, `image.registry` is where you pushed the images, and the `environments` entry ties `default` to the namespace `cma`. Also add a top-level `release` line with your image tag's version, or the chart will refuse later upgrades.